**Q: Since a daemon holds `mcpdo` connections, won't a relative path like `build/index.js` resolve against the daemon's directory? Should I use absolute paths to be safe?**

Relative paths work as you'd expect. A stdio server started by `connect` in `mcpdo`, the experimental MCP Inspector client, runs with the working directory and command resolution of the shell where you ran `connect`. It doesn't take them from `mcpdod`, the background daemon that holds the connection.

```bash
mcpdo connect node build/index.js
```

In this command, `build/index.js` is relative to your shell's current directory, and the bare command name `node` resolves the way your shell would resolve it.